Marco builds an events dashboard in Vue and wants a live Zoom call in one panel, beside the agenda, without taking over the page. Zoom Meeting SDK Web Component View is designed for this. A call to `ZoomMtgEmbedded.createClient()` returns a client instance, and that client renders meeting components within a container element that the developer picks.

```javascript
const client = ZoomMtgEmbedded.createClient();
await client.init({ zoomAppRoot: meetingSDKElement });
client.on('connection-change', callback);
client.off('connection-change', callback);
```

The API is Promise-based, so Marco writes it with async/await. He subscribes to events with `on()` and unsubscribes with `off()`. According to the Component View skill in the Zoom plugin for Claude, this approach suits custom layouts and apps written in React, Vue or Angular best.